**Code Review and security features in Claude spend reports**

Code Review and security features appear as separate line items in spend reporting for Claude Team and Enterprise plans. They are part of a set of activity that was previously grouped under Claude Code. Anyone reading the Claude Code entry in a spend report should therefore also check these separate line items, because that activity is no longer grouped under Claude Code.